The request looks right to the developer of a crop-advisory chatbot. It sets `bill_to: "user_profile"` in `billing_policy`, and the profile it names is linked to a farming cooperative's own Claude organization. The Claude API still returns 403 `linked_billing_required`.

Linked billing is the Claude Platform OAuth beta feature that charges requests to a customer, and this error means Anthropic has limited the developer's organization to billing customers. With the first two causes ruled out (a request that bills no customer, and a profile linked to the app owner's own organization), the third is the user profile's `access_type`. If it isn't `passthrough`, update the profile with:

```json
"access_type": "passthrough"
```

The change can take about 10 minutes to take effect, so a request sent right after the update may still be refused.